**Q: I'm implementing the action that keeps a key pressed for a while in the Claude beta Messages API's computer toolset. The duration is in milliseconds, right?**

It is in seconds. The action is `hold_key`, with the input type `BetaComputerHoldKeyInput`, and it holds down a key or key combination for a specified duration. Its `duration` field is a number of seconds with a maximum of 300, so a value of 2 means two seconds and anything above 300 is out of range.

The second field, `text`, is a string naming the key or key combination to hold. `hold_key` uses the same key syntax as the toolset's `key` action. The call is represented by a `BetaComputerHoldKeyToolUseBlock` with `name` set to `"hold_key"`.